**Getting session audio and video out to a broadcast server**

A developer at a small online fitness studio has built a custom video class app whose backend runs on Linux servers. She wants each class to go out to a broadcast server as it happens, and she needs to know which stages the pipeline should have and in what order.

The video-sdk skill in the partner-built Zoom plugin for Claude, kept in the GitHub repository anthropics/knowledge-work-plugins, includes an example called Live Streaming (Linux). It describes a typical pattern for the Zoom Video SDK in three steps:

1. Capture the raw audio and video.
2. Mux (combine the streams) or encode them as needed.
3. Push the result to an RTMP or WebRTC destination, these being the two delivery protocols the example names.

The middle step is conditional, so she does only the muxing or encoding her setup calls for.